**Activation timing for the four EFS features**

`data_retention_exemption`, `cmek`, `storage`, and `human_review_exemption` are the four features in `programs.efs.features` on a Claude Platform user profile. For a customer that a platform marked for Enterprise Frontier Safeguards (EFS), Anthropic's approval is followed by all four turning `active`. This usually happens within seconds, although a few minutes is possible. The timing is stated for customers the platform marked.